**Annotated helper: naming the policy behind a tool call (Python)**

Every `agent.tool_use`, `agent.mcp_tool_use`, and `agent.custom_tool_use` event in Claude Managed Agents (beta) reports its permission check, whichever policy applies. The field `evaluated_permission` holds the outcome (`"allow"`, `"ask"`, or `"deny"`), and `evaluation` is an object whose `type` names the policy responsible. This function takes an event parsed into a dict:

```python
def describe(event: dict):
    outcome = event.get("evaluated_permission")
    evaluation = event.get("evaluation")
    if evaluation is None:
        policy = {"allow": "always_allow", "ask": "always_ask"}.get(outcome)
        return outcome, policy, None
    nested = evaluation.get("evaluated_permission", {})
    return outcome, evaluation.get("type"), nested.get("reason_code")
```

**The optional outcome.** On Amazon Bedrock, an `agent.custom_tool_use` event includes `evaluated_permission` only when one of the agent's custom tools sets a `permission_policy`, so the helper uses `.get`.

**The missing `evaluation` branch.** Events recorded before `evaluation` existed lack it, and they map `"allow"` to `always_allow` and `"ask"` to `always_ask`. A call to a tool that is not enabled in the session also lacks it: the server denies the call without evaluating any policy and sets `evaluated_permission: "deny"`. The helper returns no policy in that case.

**The nested object.** `{"type": "always_allow"}` accompanies `"allow"`, and `{"type": "always_ask"}` accompanies `"ask"`. Only `auto`, the policy where the server evaluates each call, nests an `evaluated_permission` object. Its `type` duplicates the top-level outcome, and it adds `reason_code` for `ask` and `deny`.

| Outcome | `reason_code` | Reading |
| --- | --- | --- |
| `ask` | `indeterminate` | No determination; paused for approval |
| `deny` | `high_risk` | Evaluated as high-risk |
| `deny` | `indeterminate` | Denied without a determination, such as when out of credits or at a spend limit |

Use these codes for branching and audit records, not end-user display, and tolerate values you don't recognize.